Claude Managed Agents, Anthropic's pre-built and configurable agent harness, has beta status on every model. It is offered on four platforms, each in beta: the Claude API, Amazon Bedrock, Claude Platform on AWS, and Claude Models on Google Cloud (Anthropic managed). On the three cloud platforms, some features and session behavior differ from the Claude API.